**Writing the Word report to a local folder**

*Okay, the `docx` Skill made my report and I've got its ID sitting in a variable. I was about to open a file handle and invent a name like `output.docx`. Is there a neater way in Python?*

The Anthropic Python SDK covers both parts through the Files API. One call fetches the metadata, which includes the `filename`. A second call downloads the content, and the object it returns has a `write_to_file` method:

```python
file_metadata = client.files.retrieve_metadata(file_id=file_id)
file_content = client.files.download(file_id=file_id)
file_content.write_to_file(file_metadata.filename)
```

Here `file_id` is the value that the Claude Messages API returned after the Agent Skill created the document. When a response contains several IDs, run these three lines once per ID.